**`--register-ca` and its replacement, `--ca-dir`**

`--register-ca` is a line in the `setup` service's command in the reference `docker-compose.yaml` for a Claude Enterprise MCP tunnel. For "Your own CA", add your certificate authority (CA) to the tunnel with an Owner, then replace that line:

```yaml
      - --ca-dir=/data/own-ca
```

From the deployment directory, copy the CA in and run setup:

```bash
sudo install -d -m 0700 -o 65532 -g 65532 data/own-ca &&
  sudo install -m 0400 -o 65532 -g 65532 /path/to/ca.crt /path/to/ca.key data/own-ca/ &&
  docker compose run --rm -T setup
```

Afterward, move a newly created `ca.key` from its creation directory to your secrets manager. Setup reads the copy in `data/own-ca`, so that one stays.